# Glossary: five terms for harness builders working with Claude Sonnet 5.5

A harness is the code that runs the tool loop around the model on the Claude API. The terms below come up when that loop serves a live user.

**Progress-update `thinking` block.** Claude Sonnet 5.5 writes notes for the user between tool calls, covering what it found and what comes next. A note that exceeds a sentence or two is returned in this kind of block, while briefer remarks remain `text`. With `thinking.display` at its default, the block's text is empty.

**Silent turn.** This is a long agentic turn that appears to produce nothing because the client draws only `text` blocks. Chat interfaces and other products watched in real time suffer most. The cure is to obtain note summaries and show each `thinking` block that contains text.

**Turn-scoped system message (in beta).** A harness uses it for a one-turn reminder. After several consecutive tool-calling steps with no text or progress update for the user, five for example, the harness appends the reminder after the latest tool results. At `high` effort, with a user-messaging tool available to Claude Sonnet 5.5, updates become more frequent and the longest silences shrink, with no measurable change in task quality. If the turn stays quiet, the harness stops after two or three.

**Indirect prompt injection.** These are malicious instructions carried in tool results or other content read during a task. Claude Sonnet 5.5 is trained to resist them, and it sometimes suspects a genuine user message of being one.

**Task budget (in beta).** This feature adds a countdown resembling a homemade token counter. A harness's own countdown after tool results can trigger the injection suspicion and doesn't belong in sessions where users type mid-turn. Task budgets haven't been seen to cause it, but if the misread appears with one set, try the session without it.